**Release status of session budgets**

Session budgets are part of Claude Managed Agents, which is in beta under the header `managed-agents-2026-04-01`. The beta is offered on the Claude API, Claude Platform on AWS and Claude Models on Google Cloud (Anthropic managed). It is not eligible for zero data retention (ZDR), with one exception: self-hosted Managed Agents under Legacy ZDR. Sessions are stateful resources, and their transcripts persist until you delete them.